**I mistyped the project number when registering a Cloud Storage bucket for Enterprise Frontier Safeguards. Nothing uses it yet. How do I drop the record and start over?**

Delete the External Storage (Anthropic's record of the bucket), then register the bucket again. In this beta feature, the delete works when no workspace has ever used the record, so its status is `pending_configuration` or `available`. Anthropic deletes it at once and returns the `id`. With the Python SDK:

```python
client = anthropic.Anthropic()

deleted = client.beta.organization.external_storage.delete(
    "estrg_01SDCCSbTxrXDpWc1phhtcfK"
)

print(f"id: {deleted.id}")
```

The Claude Console lists the same record under **Storage destinations**. If it shows **Needs setup** or **Ready**, open its row menu and select **Delete**. Your bucket and Anthropic's grants stay in your project either way.